**Q: One of Claude's clarifying questions in my Python Agent SDK app got resolved while the user was apparently away from the keyboard. Can I tell that apart from a real answer?**

Yes. The output of the built-in `AskUserQuestion` tool has an integer field named `afkTimeoutMs`. It is set when the dialog auto-resolved because the user was inactive, and its value is the number of milliseconds of inactivity after which that happened. When the user answered, the key is absent, so testing for it in `UserMessage.tool_use_result` separates the two cases.

```python
timeout = result.get("afkTimeoutMs")
if timeout is not None:
    print(f"Auto-resolved after {timeout} ms of inactivity")
else:
    print("The user answered")
```